**Block versus degrade: how `supplier-quote-request` handles an incomplete flag**

In the claude-for-manufacturing plugin, `supplier-quote-request` receives the supplier-caused flag from `root-cause-capa`. The flag is the payload saying whether a vendor caused a defect. When something is missing, the flag's contract prescribes one of two responses. To block is to stop without starting the sourcing action. To degrade is to continue while stating the limitation.

| Situation | Response | Reason or required statement |
|---|---|---|
| `approval_state` is not `approved` | Blocks | Report the flag as an unapproved finding and name who needs to own it |
| `part_revision` absent | Blocks | The revision check cannot clear |
| `supplier_id` absent | Blocks | No determination exists without a named supplier |
| `evidence_against` absent as a field | Blocks | The producer did not follow its own ranking discipline |
| `evidence_against` present and empty | Degrades | Proceed, stating that no contradicting evidence was found |
| `recurrence` is `no_searchable_history` | Degrades | State that history could not be searched |
| `lot_number` absent | Degrades | Widen the scope and say why it had to widen |

The two `evidence_against` rows show the sharpest contrast. An empty list lets the skill carry on with a disclosure, while a missing field halts it, because the absence signals that `root-cause-capa` skipped its own discipline.

Two of the degrade rows also carry a prohibition. A `recurrence` value of `no_searchable_history` is never to be read as a first occurrence, which has its own value, `first_occurrence`. A missing `lot_number`, which would identify the implicated material lot, never justifies narrowing the scope. The skill only widens it.